**`types`, `types[]`, `--type` and `Types`**

These four names refer to one filter in Claude Managed Agents (beta). It limits a listing of a session's past events to specific event types, such as `agent.tool_use`. The form depends on the client:

- Python: `types`
- curl: `types[]`
- CLI: `--type`
- C# and Go: `Types`

The CLI flag is singular, while the other forms are plural. In Python the filter looks like this:

```python
client.beta.sessions.events.list(session.id, types=["agent.tool_use"])
```